`assets/FDA-Clinical-Protocol-Template.md` is a file in the clinical-trial-protocol skill of Anthropic's anthropics/healthcare GitHub repository. It holds the NIH-FDA clinical trial protocol template, a suggested format for Phase 2 and 3 trials funded by the National Institutes of Health (NIH) and run under a Food and Drug Administration (FDA) Investigational New Drug (IND) or Investigational Device Exemption (IDE) application. Its part titled "5 Study Population" includes the subsections 5.2 Exclusion Criteria, 5.3 Lifestyle Considerations and 5.4 Screen Failures.